A new joiner's first-day needs set the standard for what stays in a team's Claude Code context file, according to Louis Claxton's AI-native SDLC playbook, published by Anthropic on August 21, 2026. Three kinds of content survive the trim: commands for building, testing and linting, the conventions that matter, and Claude's recurring mistakes. The starting draft is not written by hand. An engineer runs `/init` in the repo, Claude generates the file from what it finds, and the trimmed result is the CLAUDE.md. The playbook's example opens like this:

```markdown
# Payments service

## Commands
- Build: make build
- Test: make test (unit), make itest (integration, needs docker)
- Lint: make lint (runs in CI; fix before pushing)
```